Bucket counts are the recorded output of a categorization round in `/claude-api hillclimb`: how many remaining eval failures of the Claude-powered app fall under artifact gap, grader disagreement, harness / infra, structural and variance. They go into that round's `vN/change.md`, taking the place of a content diff. The user is told that N of the remaining M failures are not artifact gaps, along with what each cluster needs. Each bucket then gets its own remedy, and no blanket content round is run against all of them.